**Stopping sandboxed commands from overwriting my `.env`**

My agent, built on the Python Agent SDK, runs build scripts in the sandbox, and I don't want any of those commands to change the project's `.env` file. Can I protect one specific file? Would just writing `.env` do?

**Answer:** You can protect it, and the entry should be the file's absolute path. List that path under `denyWrite`, which sits inside the `filesystem` key of your sandbox settings:

```python
from claude_agent_sdk import ClaudeAgentOptions

options = ClaudeAgentOptions(
    sandbox={
        "enabled": True,
        "filesystem": {"denyWrite": ["/home/user/project/.env"]},
    }
)
```

The setting keeps sandboxed commands from writing to the listed file. By default in Python, commands run unsandboxed if the sandbox fails its startup check, so add `"failIfUnavailable": True` if the run should stop in that case.